# Glossary: the vocabulary of a Claude Messages API stream

**Streaming.** A way of receiving a Message piece by piece instead of in one response. A request opts in by including `"stream": true`, and the Claude API then replies with server-sent events.

**Server-sent event (SSE).** One unit of the stream. It pairs a named event type on an `event:` line with JSON on a `data:` line:

```sse
event: content_block_stop
data: {"type": "content_block_stop", "index": 0}
```

**`message_start`.** The opening event. Its payload is a `Message` object with an empty `content` array.

**Content block.** One part of the reply, such as text, thinking or a tool call. Three event types deliver it, and all three include the block's `index`.

**`content_block_start`.** Announces a block. For text, the block begins blank: `"content_block": {"type": "text", "text": ""}`.

**`content_block_delta`.** Adds to the block. A block has at least one of these and can have many.

**`content_block_stop`.** Marks the end of the block.

**Delta type.** The `type` inside a delta, which tells the client what the delta holds:

| Delta type | Contents |
| --- | --- |
| `text_delta` | A piece of text, in `text` |
| `input_json_delta` | Part of the input for a `tool_use` block |
| `thinking_delta` | Thinking output |
| `signature_delta` | The signature, sent as the last delta of a `thinking` block |

**`message_delta`.** Follows the content blocks and reports top-level changes to the final `Message`. A stream contains one or more of them.

**`message_stop`.** The single event that ends the stream.